**Q: My collector needs a bearer token. If I also set headers just for logs in Claude Code, they replace the general ones, the way the logs endpoint does, right?**

Headers behave differently from endpoints. Claude Code sends OTLP authentication headers from `OTEL_EXPORTER_OTLP_HEADERS`:

```bash
export OTEL_EXPORTER_OTLP_HEADERS="Authorization=Bearer token"
```

The per-signal variables, `OTEL_EXPORTER_OTLP_METRICS_HEADERS` for metrics and `OTEL_EXPORTER_OTLP_LOGS_HEADERS` for logs, are merged with those general headers for their signal. They don't replace them. A per-signal endpoint or protocol variable, by contrast, is used instead of the general one. So if you set `OTEL_EXPORTER_OTLP_LOGS_HEADERS`, expect log exports to carry the general headers combined with your logs headers.